# True or false: four claims about self-hosted environments in Managed Agents

Each claim below concerns Claude Managed Agents environments with `config.type: "self_hosted"`, where a worker process that you run executes the agent's tools.

**1. "Self-hosting means Anthropic never sees what the tools return."**
False. What differs from `config.type: "cloud"` is who runs the container: Anthropic does in cloud mode, and you do in self-hosted mode. Tool inputs and outputs still go to Anthropic's control plane.

**2. "Pool size and capacity go in the environment's config."**
False. This Python SDK call shows the complete config:

```python
client = anthropic.Anthropic()

environment = client.beta.environments.create(
    name="self-hosted", config={"type": "self_hosted"}
)
```

No sub-fields exist for pools, capacity or networking. You manage those in your own infrastructure.

**3. "`web_fetch` runs on Anthropic's servers even when the sandbox is mine."**
True, and the same holds for `web_search`. Both run at Anthropic in either environment type, so your container does not contain them. To constrain them, turn them off in the agent toolset or set `allowed_domains` / `blocked_domains` there.

**4. "`EnvironmentWorker.run_one()` claims a single work item and processes it."**
False. `EnvironmentWorker`, the SDK class that implements the worker, has no such method. Claiming is the job of `.run()` or of the mid-level poller. The single-item method is `.handle_item()`, and it works only on an item that has been claimed beforehand.